Typing "yes, do it" as a chat message was one developer's plan for releasing a held action in a wedding-seating planner built on Claude Managed Agents. The Anthropic Java SDK has a dedicated event for that decision, the tool confirmation.

The class is `BetaManagedAgentsUserToolConfirmationEventParams`, in the package `com.anthropic.models.beta.sessions.events`. Its builder needs two values. `.toolUseId(...)` receives the `id()` of the tool-use event that paused, which ties the answer to one specific call. `.result(...)` receives either `Result.ALLOW` or `Result.DENY`, both nested inside the same class. Here `event` is the paused tool-use event taken from the session's event stream:

```java
import com.anthropic.models.beta.sessions.events.BetaManagedAgentsUserToolConfirmationEventParams;
import com.anthropic.models.beta.sessions.events.EventSendParams;

var call = event.asAgentToolUse();
client.beta().sessions().events().send(session.id(), EventSendParams.builder()
    .addEvent(BetaManagedAgentsUserToolConfirmationEventParams.builder()
        .toolUseId(call.id())
        .result(BetaManagedAgentsUserToolConfirmationEventParams.Result.ALLOW)
        .build())
    .build());
```

Refusing the call is the same request with `Result.DENY`.